**Running AlphaFold2 or scGPT without your own NVIDIA GPU**

A researcher who has no NVIDIA GPU to connect can still have Claude run scGPT, Borzoi, ESM-2, DiffDock-L, Boltz-2, or AlphaFold2 by going through a cloud GPU service's connector, which links Claude to that outside service. The cost is charged to you by the GPU service. Connecting your own compute with an NVIDIA GPU is the alternative, and it covers those six plus other models. Both routes are part of Claude Science in Claude.